A tool that shows all vaults and then the credentials inside each one needs two AWS IAM permissions on Claude Platform on AWS. The first call, `GET /v1/vaults`, is authorized by `aws-external-anthropic:ListVaults`. Opening a vault (`GET /v1/vaults/{id}`), listing its credentials (`GET /v1/vaults/{id}/credentials`) and viewing one credential (`GET /v1/vaults/{id}/credentials/{id}`) are authorized by `aws-external-anthropic:GetVault`. The tool cannot display secret values, because those reads never return a credential's secret fields.